Opus, Sonnet, and Haiku models make up the whole list for the browser use tool on Microsoft Foundry (hosted on Azure). Claude Platform on AWS and Amazon Bedrock (bedrock-runtime) both list a further family for Messages API requests that declare `browser_toolset_20260801`, in versions 5, 5.1, and 5.2. A developer choosing among these three platforms therefore needs one of the two AWS options to browse with a Claude Fable model.